When a mod in Claude Code makes its own call with `$.tool.call` or `$.mcp.call`, the `sec-default` mod's hold on deny rules does not apply to it. That hold, titled "Deny rules hold", deals with a person's hooks giving answers on `tool.check` or `tool.judge`. An administrator who wants control over a mod's direct calls limits which mods load at all, admitting only the organization's managed mods and the built-in ones. The managed option that does so is `allowManagedModsOnly`.